**Which terms of service cover me when I use Claude Code? I'm on a Max plan, and my coworker uses an API key.**

The two of you fall under different agreements. Your Max subscription is one of the individual plans (Free, Pro, Max, and Ultra), and Claude Code use on any of those is subject to Anthropic's Consumer Terms of Service. Your coworker counts as a Claude API user, which puts their Claude Code use under the Commercial Terms of Service. The Commercial Terms also apply to people on Team and Enterprise plans. You can read both documents on Anthropic's site, at anthropic.com/legal/consumer-terms and anthropic.com/legal/commercial-terms.